# Code review: a Bash hook script for Claude Code

A teammate submitted this script for a `PostToolUse` command hook, which Claude Code runs after a tool call with JSON context on stdin:

```bash
#!/bin/bash
INPUT=$(cat)
FILE_PATH=$(echo $INPUT | jq -r '.tool_input.file_path')
wc -l $FILE_PATH
```

**Why a small script gets a review.** A command hook runs with the full permissions of the user's account and can read, change, or delete whatever that account can. Hook commands should be reviewed and tested before they go into the configuration.

**Comments**

1. Quote the shell variables: `"$VAR"`, never `$VAR`.
2. The input is trusted blindly. Validate it before use.
3. Nothing stops path traversal. Check for `..` in the path.
4. Sensitive files such as `.env`, `.git/`, and keys should be skipped.

```bash
#!/bin/bash
INPUT=$(cat)
FILE_PATH=$(echo "$INPUT" | jq -r '.tool_input.file_path // empty')

case "$FILE_PATH" in
  ""|*..*|*.env|*.git/*|*.key) exit 0 ;;
esac

wc -l "$FILE_PATH"
```

5. The settings entry should give the script's absolute path through `${CLAUDE_PROJECT_DIR}`, the placeholder for the project root. In exec form the path needs no quoting:

```json
{
  "type": "command",
  "command": "${CLAUDE_PROJECT_DIR}/.claude/hooks/count-lines.sh",
  "args": []
}
```

In shell form, wrap the path in double quotes:

```json
{
  "type": "command",
  "command": "\"${CLAUDE_PROJECT_DIR}/.claude/hooks/count-lines.sh\""
}
```